**In Zoom's device flow, does Zoom call my device back once the user approves?**

No, the device has to ask. The OAuth guide in the partner-built Zoom plugin, part of Anthropic's knowledge-work-plugins repository, has the device poll the token endpoint during the Device Authorization Flow. Every `interval` seconds, a value returned by the earlier `POST /oauth/devicecode` call, it sends this request:

```
POST /oauth/token
grant_type=urn:ietf:params:oauth:grant-type:device_code
device_code={DEVICE_CODE}
```

Here `{DEVICE_CODE}` stands for the `device_code` from that same earlier response. The device repeats the request until it succeeds or times out, while the user enters the displayed code and clicks "Allow" on a phone or computer.